**Comparing prompts by the tokens they consume**

A quiz-generation startup is testing two prompts to see which uses fewer tokens per exam. Long exams pause and are continued by the Claude SDK, and the analyst wonders whether the reported figure describes the last request or the whole exam.

Under automatic resuming for Resumable Messages (beta, header `resumption-2026-10-08`), `usage` is the total of the turn, across the requests that made it up. When one model served the turn, that field is all the comparison needs.

The exception is a turn that more than one model served. In that case `usage` covers only the last model, and `usage.iterations` covers all of them. An experiment that logged just `usage` would undercount those exams, so the analyst should read `usage.iterations` for any turn involving several models.